# The life of a tool call in a Claude Code mod

A Claude Code mod reacts to events through hooks, JavaScript functions registered with `on`. Each hook receives three arguments: the mods API as `$`, the event as `e`, and the next handler in the chain as `next`.

The `tool.call` event fires at the moment Claude Code is about to run a tool. It covers more than the main conversation, because calls made by a subagent and calls to MCP tools fire it as well. A hook on this event can refuse the call, change its arguments, or let it through.

The event object carries the details. `e.tool` holds the tool's name, and the arguments sit directly on `e`: a Bash call has `e.command`, and an Edit or Write call has `e.file_path`. Calling `next(e)` hands the call onward, and Claude Code then runs the permission check followed by the tool itself.

The way a hook uses `next` shapes the call. Passing changed arguments to `next` alters what runs. Calling `next(e)` a second time retries the call, which suits a hook that finds `isError` on the first result:

```javascript
on('tool.call', { tool: 'Bash' }, async ($, e, next) => {
  const first = await next(e)
  if (first.isError) return next(e)
  return first
})
```

Here a failed Bash call runs once more, and the hook returns the second result.

One layer comes earlier than all of this. Hooks in managed settings run before any mod's `tool.call` hook, and a call that a managed hook blocks never reaches a mod's `tool.call` hook at all.